To replace the server's summarization prompt when compacting a whole conversation in the Claude API's beta Messages API, a request supplies `instructions`, which substitute for that prompt on that request. If none are supplied, the server's prompt is used. A value that is empty or holds nothing but whitespace is treated as though it had not been sent. These rules govern `instructions` on `BetaSummarizeCompaction`.